**`stop_reason` set to `pause_turn`: meaning and correct reply**

`stop_reason` on a Claude Messages API response can hold the value `pause_turn` when Agent Skills are in use. It signals that the API paused a long-running Skill operation, which can occur because Skills might carry out work needing multiple requests. Claude picks up its turn once the response is passed back as-is in a later request. That request must also carry the response's container ID; otherwise files from earlier in the turn are lost. In Python:

```python
if response.stop_reason == "pause_turn":
    messages.append({"role": "assistant", "content": response.content})
    # resend with "id": response.container.id in container
```